Message threads are a beta feature of the Messages API, launched on November 2, 2026. With a thread, the API keeps the conversation on the server, so each later request sends only the new messages. Long conversations and agent loops benefit through smaller requests and a lower time to first token. The feature is enabled with this beta header value:

```
message-threads-2026-08-12
```